A university's employment counsel must explain why he believes a lab technician over a supervisor. He wants reasoning that a colleague can check, and he formed no impression of either person's manner when they spoke.

The memo template of the internal-investigation skill, in the employment-legal plugin of Anthropic's claude-for-legal repository, gives a fixed set of factors for each determinative witness, meaning one whose account decides a finding. Internal consistency is marked Consistent or Inconsistent, with specifics. Corroboration covers the documentary or other evidence that supports or undermines the account. Motive records any reason to credit or discount it. Demeanor holds the attorney's observations if interviews were in person and is left blank if not applicable or not observed, so his stays empty. The closing assessment is Credit, Do not credit or Partially credit, with its basis.